An engineering manager's teams pick up work only when it lands in Jira. BigID has flagged risks under one policy across several data sources, and she would like each source's problems to arrive as a separate item.

That is the job of `bigid-create-jira-tickets-for-policy-violations`, a skill in the BigID plugin for Claude. It takes the BigID Security Posture risk cases for a given policy and turns them into Jira tickets, one ticket per data source. If the policy's cases span four data sources, the result is four tickets. The skill's description says to use it whenever a user wants to "ticket," "file," or "track" BigID findings, so her request to file the findings for a policy she names fits its purpose.